**Seeing that a long run is still alive**

Jonas starts a ten-minute stress run against his fleet-tracking MCP server and redirects the output to a file. He wants to watch how it is going without corrupting that file.

An MCP Inspector load test prints a progress line to stderr every `--load-progress` seconds (default `5`). The line shows the totals so far, plus the completion rate and the p50 and p99 of successful calls over the last interval:

```
[load 12.0s] 1234 calls (1230 ok, 4 failed), 102.3/s, p50 12.1 / p99 40.2 ms
```

It is prefixed `warm-up` during a warm-up and `stage N` in a stepped run. Progress never reaches stdout, so the redirected summary stays clean, and `--quiet` turns it off.

```bash
mcp-inspector --cli <server> --method tools/call --tool-name search \
  --tool-arg query=mcp --load --load-duration 600 --load-progress 10 > summary.json
```